**Getting a file into Claude Code's context by name**

To point Claude at a specific file while working in Claude Desktop's Code tab, type `@` and then the filename; the file joins the conversation context. At the very start of a cloud session this can seem broken, because no files can be listed until a first message has been sent. The workaround is to submit that first message without the file, then reference the file in your second message. This way of adding context is called an @mention.